**I grabbed a plugin on my own, nothing to do with my employer. Its hooks work on my computer but not when Claude Desktop connects to my remote box over SSH. What are my options?**

Install the plugin on the remote machine. Claude Desktop can omit hooks when it copies a plugin over, and a remote install is the fix for plugins that don't come from your organization. Two exceptions apply. If your organization relies on this plugin's hook to block actions, skip the self-install and ask your administrator to define the hook on the remote machine. If your organization limits hooks, ask your administrator to add the hook to managed settings instead of installing the plugin.